Where do the public keys come from? A developer adding agent access to a veterinary clinic scheduler has an incoming signed token and nothing to check the signature against.

The token is a workload authorization grant, a short-lived JWT that Anthropic signs for an agent in Claude Managed Agents (beta, available by request). Its `iss` claim holds a customer issuer, an Anthropic URL that identifies the organization running the agents. The order of steps matters:

1. Confirm that `iss` matches a customer issuer already stored on the authorization server. No keys get fetched until it does.
2. Read `/.well-known/openid-configuration` under that URL.
3. Check that the document's `issuer` equals the URL.
4. Fetch the keys at its `jwks_uri`.

The key identified by the grant's `kid` header then verifies the signature.